**Team memo: getting started with Claude Academy**

Claude Academy is where Anthropic publishes structured courses and tutorials on AI and Claude. Using it costs nothing, and you can browse the catalog before you ever sign in, so take a look and note the courses that interest you.

**Signing in.** Academy is at its own address, apart from Claude, so expect a one-time authorization even if you use Claude every day. Click "Sign in", approve at claude.ai, and you land back in Academy. Your Claude account is your Academy identity, which means there is no second account to look after. Anyone who doesn't have a Claude account should create one at claude.ai before trying.

**If Academy says you haven't been added to your organization yet.** The message means that your Claude account isn't attached to our organization's Academy access. You can't fix this from inside Academy. Ask our Claude admin to add you. When that is done, follow these steps:

1. Sign out of claude.ai.
2. Sign back in.
3. Re-authorize Academy.

**A note for companies in Anthropic's partner program.** An email domain that was allowlisted for partner access on Skilljar, the platform behind Anthropic's old course site, isn't switched on automatically in Claude Academy. Partner training continues at anthropic-partners.skilljar.com. The old course site that is closing is anthropic.skilljar.com, and its closure leaves the partner site unaffected.